How few steps does it take to get from an existing environment to a session in Claude Managed Agents with Ruby? Two. The model, system prompt and tools are first saved on an agent, which is versioned and can be reused by later sessions. A session is then started with a reference to that agent plus the environment's ID. Step one is `client.beta.agents.create`, and step two is `client.beta.sessions.create`, which needs an agent that already exists.

```ruby
# Step 1: the agent holds model, system_ and tools
agent = client.beta.agents.create(
  name: "Coding Assistant",
  model: :"claude-opus-5-6",
  system_: "You are a helpful coding assistant.",
  tools: [{
    type: "agent_toolset_20260401",
    default_config: {permission_policy: {type: "auto"}},
    configs: [
      {name: "web_fetch", enabled: false},
      {name: "web_search", enabled: false}
    ]
  }]
)

# Step 2: the session references the agent and an environment
session = client.beta.sessions.create(
  agent: agent.id,
  environment_id: environment.id
)
```